Claude in Chrome, Anthropic's Chrome extension for browser use, is offered on paid Claude plans: Pro, Max, Ultra, Team, and Enterprise. Subscribers can reach it from three places, namely the Chrome side panel, Claude Cowork, and Claude Code. On Enterprise plans, the side panel keeps the classic experience until an owner has enabled both Claude in Chrome and Cowork in the cloud.